**Reading "sent no response or progress for 300s; aborting."**

A tool call in Claude Code can end with Claude receiving text like the following in place of a result:

```plaintext
MCP server "rooms" tool "install_on_tablets" sent no response or progress for 300s; aborting.
```

In this example, `install_on_tablets` on the `rooms` MCP server spent five minutes, written as `300s` for 300 seconds, without returning an answer or sending a progress update, which is a short message on how far along it was. The message means the tool reached Claude Code's idle timeout, its built-in time limit for MCP tools.